Before its release, Claude Fable 5.2 was given 46 of the 50 tasks in Anthropic's DeepResearch Bench II research subset; the four biology tasks were omitted. On the 44 fully graded tasks it scored 57.7% at `high` effort for $4.86 USD per task. Claude Sonnet 5.5 at `high` sat 0.5 points lower (95% interval -1.2 to 2.2), and Fable 5.2 cost 4.3 times as much. Relative to Claude Opus 5.5 at `medium`, the difference was -1.9 points (-3.6 to -0.2), with Fable 5.2 costing 2.9 times as much.